A comparison of Claude models "at their defaults" does not always hold the effort level constant. Among the models run on Anthropic's internal agentic-coding benchmark, `high` is the default for three: Claude Fable 5.2 (on the Messages API), Claude Fable 5.1, and Claude Sonnet 5.5. The one of these four whose default effort is `medium` is Claude Opus 5.5.